**Q: One of our Anthropic review cases shows as closed. How can I tell why, and could it reopen?**

It won't reopen, because a closed case stays closed. On the Claude API's beta List Review Cases endpoint (`GET /v1/compliance/review/cases`), a case's `status` is an object whose `type` is `open` (Anthropic is waiting for a response) or `closed` (Anthropic has stopped waiting). A closed status includes a `reason` that never changes afterwards:

```json
"status": {
  "type": "closed",
  "reason": { "type": "window_ended" }
}
```

`responded` means Anthropic recorded a response. `window_ended` means the time to respond ran out with no response. `ended_by_anthropic` means Anthropic ended the case before that time was over. New reason values can appear, so accept one that your code doesn't know.